`types.disabled.supported` and `types.between_tools.supported` are the two attributes that the Anthropic Python SDK exposes for checking how a Claude model turns off thinking. They live on `model.capabilities.thinking.types`, where `model` comes from the Models API through `client.models.retrieve()`. The code confirms that `model.capabilities` is present before reading deeper.

```python
import anthropic

client = anthropic.Anthropic()

model = client.models.retrieve("claude-haiku-5-5")

if model.capabilities:
    types = model.capabilities.thinking.types
    print("disabled:", types.disabled.supported)
    print("between_tools:", types.between_tools.supported)
```

A value that prints as unsupported returns a 400 error when sent as `thinking.type` on the Messages API.